**`prStatusFooterEnabled` in Claude Code**

`prStatusFooterEnabled` is the Claude Code key that turns off the PR review status badge in the prompt footer, along with the pull request check behind that badge. Its scope is global config. It is one of the short group of keys that Claude Code keeps in `~/.claude.json`, so it belongs in that file and not in a `settings.json` file such as `~/.claude/settings.json` or `.claude/settings.json`.